**A note to a new teammate picking up our Claude CMEK work**

Hi Ilse,

You are taking over the customer-managed encryption key (CMEK) project next week, so here is what to confirm in Claude before anyone opens Google Cloud KMS.

The same kind of Cloud KMS key can be put to use in three products: Claude Platform, Claude Enterprise, and Claude Models on Google Cloud (Anthropic managed). Whichever one a team uses, check three organization-level items. CMEK has to be turned on for the organization, the Compliance API has to be on, and Anthropic must have approved the organization for Access Transparency.

Next, check your own role. Our developers work on Claude Platform, where the setup takes an Organization Admin. You will also need a workspace that retains data. I suggest making a new one, because existing data stays under Anthropic's key. If the Claude Enterprise group asks for help later, their setup takes an Owner or Primary Owner, and that person should learn which features turn off or change before going ahead.

Dev on the cloud team will create the key, and he needs our Anthropic organization ID. Copy it from the Organization page in the Claude Console (`https://platform.claude.com/settings/organization`). In claude.ai, the place to look is **Organization settings**, on the **Organization and access** page. Send him the UUID alone, without the `org_` prefix.

You do not have to work through the setup unaided. Claude Code can set the feature up for you if you give it this prompt:

```text
/claude-api help me configure a customer-managed encryption key with Google Cloud KMS
```

Regards,
Anselm